**Q: I've collected my Zoom SDK logs and I'm still stuck. Who do I actually send them to, and what should go with them?**

The Zoom plugin for Claude, in Anthropic's knowledge-work-plugins repository, names two channels in its "SDK Logs & Troubleshooting" reference for help with Zoom SDK logs and tracking IDs. You can open a support ticket at https://devsupport.zoom.us/, or you can post on the Developer Forum at https://devforum.zoom.us/.

Whichever you choose, include the tracking ID and the relevant logs in your request. The tracking ID here is the Web Tracking ID, the value of the `x-zm-trackingid` response header visible in the browser DevTools Network tab, which helps Zoom support trace a Web SDK session.